**Q: Our developers also have their own cloud provider accounts configured. When their Enterprise Admin Console sign-in expires, Claude Code will just fall back to those, and our nightly jobs keep running, correct?**

It won't fall back. After the organization sign-in ends, Claude Code doesn't switch to the developer's own cloud provider account. Nor does it switch to a provider or key in managed settings that name your organization. On those computers it refuses to start, just as it does elsewhere. (Versions before 2.1.336 refuse at most one start.)

Automation is affected too: a scheduled job or CI job that runs under a developer's sign-in can't start Claude Code once that sign-in has ended. Sign-ins last up to about a month, so plan for this.